Core Maintainer approval is the requirement for one particular decision about the Model Context Protocol's (MCP) infrastructure group, namely expanding its scope. Approving someone as a Member follows a different route, with authority held by the group's Member sponsors. Both rules belong to the MCP Infrastructure Working Group, whose charter names the `modelcontextprotocol/access` repository on GitHub as the place where access is managed.